An online school uses an MCP tunnel so Claude Enterprise can read its course catalog. A setup token sat on an internal wiki page for some days before anyone noticed. The Owner has now revoked it and asks whether the incident can be closed.

It stays open, because revoking doesn't undo what the token's holder may already have done. Until a setup token is revoked, whoever holds it can add or revoke a certificate authority (CA) on the tunnel. A CA added that way stays active after the token is revoked.

For this reason the leak response continues with a check of the tunnel's certificates and tokens. The engineer who runs the tunnel stack lists the CAs that should be there. The Owner compares that list with **Certificates** on the tunnel's page in claude.ai and checks each token as well.